**Following Claude Code from a browser or phone without connecting GitHub**

Working in a GitHub repository in a Claude Code cloud session takes a GitHub connection, made by connecting your account or, for GitHub CLI users, by running `/web-setup` in the Claude Code CLI. Those are the fixes when claude.ai/code displays nothing but a GitHub login button. A person who prefers to skip GitHub can keep Claude Code running on their own machine and watch it from a browser or phone. The feature for that is Remote Control.